**I'm new to vaults in Claude Managed Agents. I saved an API key for my MCP server as a bearer token, and the reply looks almost empty. Did it fail?**

A short `auth` object is normal for this kind of credential. When you create a `static_bearer` credential with `POST /v1/vaults/{vault_id}/credentials` (part of the Managed Agents beta), the `auth` object in the response has exactly two fields, the type and the MCP server's URL:

```json
"auth": {
  "mcp_server_url": "https://example-server.modelcontextprotocol.io/sse",
  "type": "static_bearer"
}
```

The `token` that you sent in the request is a sensitive field, so the Claude API doesn't return it. A 200 response with an `id` that starts with `vcrd_` describes the credential now stored in your vault.